**`toolRunner` is not a method in my Python client**

*I copied `client.beta.messages.toolRunner(...)` from a colleague's browser agent into my Python script and it isn't there. Did it get removed?*

Your colleague was writing TypeScript. The tool runner has a different spelling in each of Anthropic's SDKs. Python uses `tool_runner` with keyword arguments, and TypeScript uses `toolRunner` with one object:

```python
runner = client.beta.messages.tool_runner(
    model="claude-opus-5-6",
    max_tokens=1024,
    tools=[browser],
    messages=[
        {"role": "user", "content": "Open example.com and tell me its heading."}
    ],
)
```

```typescript
const runner = client.beta.messages.toolRunner({
  model: "claude-opus-5-6",
  max_tokens: 1024,
  tools: [browser],
  messages: [{ role: "user", content: "Open example.com and tell me its heading." }]
});
```

Here `browser` is your driver instance, the object that operates the browser. Both versions can run the agentic loop for an agent built on the SDK's browser toolset or computer toolset, which are in beta.